**To watch a long workflow run in Managed Agents, I list the session's threads and events every few seconds. Any downside?**

Polling spends your read limit. Every request your client makes to retrieve or list the session, its threads, or their events counts toward the read limit for Managed Agents endpoints.

Follow the run on the session's event stream instead. In Claude Managed Agents (dynamic workflows, beta), a run is one execution of a multi-agent program that the agent wrote, and the stream is where you follow it. Listing events still has a use after a reconnect, because a new stream connection delivers only events emitted after it opened.